**Q: My understanding is that `/review` in Claude Code is the quick pull request review and `/code-review` is the multi-agent one. Do I have that right?**

Yes. Claude Code 2.1.202 changed `/review <pr>` back to a fast single-pass review. For the multi-agent review at an effort level you choose, use the other command:

```
/review <pr>
/code-review <level> <pr#>
```

Separately, 2.1.202 improved an MCP error message. When a server config has `url` but no `type`, Claude Code gives a clearer error that suggests `"type": "http"`, in place of the misleading "command: expected string".